A freelance journalist covering elections wanted to know what people betting on real-world outcomes thought about a race, but she did not want to open several trading sites and copy figures by hand. She already drafted her pieces with Claude and wondered whether it could reach that information.

The Claude marketplace lists a connector for this called Lukka Prediction Markets Data MCP. It brings prediction market intelligence into Claude, with data normalized across several venues, Kalshi and Polymarket among them. Its coverage spans five areas: discovering markets, classifying them, pricing, open interest and volume. To use it, she would go to the Lukka Prediction Markets Data MCP page in the Claude marketplace and select "Add to Claude." From there she could ask about markets on her topic across those venues in one place.